**Q: We'd like to try `claude-mythos-preview` or one of the Fable models with Claude Managed Agents. Do workflow runs work on those?**

They do. A workflow run is one execution of a program that an agent writes to run many agents and combine their results, and the feature is in beta. Four Mythos models support it: `claude-mythos-5-2`, `claude-mythos-5-1`, `claude-mythos-5`, and `claude-mythos-preview`. Three Fable models do too: `claude-fable-5-2`, `claude-fable-5-1`, and `claude-fable-5`.

Support isn't limited to those two families. Several Opus, Sonnet and Haiku models also work with workflow runs, among them `claude-opus-5-6`, `claude-sonnet-5-6`, and `claude-haiku-5-5`.